The initiating-coverage skill in the equity-research plugin of Anthropic's financial-services repository requires consistent formatting across all charts in Task 4 (Chart Generation). Each chart is rendered at 300 DPI resolution and uses a professional color scheme. Labels, legends and titles must be clear. Titles carry a figure number, as in "Figure 5 - Company Timeline", and a source citation appears at the bottom of the chart.